**Q: I'm new to Postgres and the arrow symbols on JSON columns confuse me. What do they do, and how do I handle arrays and strings?**

The PostgreSQL reference in the sql-queries skill (Data Analyst plugin, Anthropic's knowledge-work-plugins repository) shows three JSON operators. `->>` returns text, `->` returns JSON, and `#>>` follows a path to return nested text:

```sql
data->>'key'  -- text
data->'nested'->'key'  -- json
data#>>'{path,to,key}'  -- nested text
```

For arrays, the skill lists three operations:

```sql
ARRAY_AGG(column)
ANY(array_column)
array_column @> ARRAY['value']
```

Strings are joined with either `||` or `CONCAT()`, and `SPLIT_PART` splits a string using a delimiter and a position:

```sql
first_name || ' ' || last_name
CONCAT(first_name, ' ', last_name)
SPLIT_PART(str, delimiter, position)
```